A portfolio manager changes her investment strategy when markets shift. She hesitates to fund an AI agent project because she fears that every change of approach will send the engineers back to rebuild the system underneath it.

Anthropic's financial services guide to building autonomous AI agents points to Strands Agents, an open source SDK for building Claude-powered autonomous agents. According to the guide, its model-driven architecture particularly suits financial analysis, where requirements evolve rapidly with market conditions. The SDK eliminates boilerplate code, and the guide says this simplicity enables teams to iterate rapidly. They can adjust agent behavior for new regulations, market conditions or investment strategies without rebuilding infrastructure. On that account, her change of strategy becomes an adjustment to how the agent behaves, while the infrastructure stays in place.